**Q: Can I just connect my work Microsoft 365 account to Claude now and let IT do their approval later?**

No, the approval has to come first. If you try to connect Claude's Microsoft 365 connector with a work or school account before admin consent is granted, you'll see an error saying that an administrator must grant app permissions before you can use the integration. The connection fails until a Microsoft Entra Global Administrator approves the necessary permissions.

This one-time consent is required in every Entra tenant, on any Claude plan: Free, Pro, Max, Ultra, Team, or Enterprise. On Team and Enterprise plans, a Claude organization owner must also enable the connector for the organization. Personal Microsoft accounts need no admin setup and aren't shown on Team and Enterprise plans.